Sharing a version number does not mean sharing a migration guide. Claude Opus 5.6 and Claude Sonnet 5.6 are both at 5.6, but a developer who upgrades one service to each model from earlier Claude versions reads two Claude Platform documents. For the service moving to Sonnet, that is the "Claude Sonnet 5.6 migration guide". For the service moving to Opus, it is the "Claude Opus 5.6 migration guide".